**Verbose validation scripts**

A verbose validation script is one whose error output says exactly what failed. In Agent Skills that check Claude's plan with a script before executing it, this verbosity helps Claude fix issues. A good message looks like this:

```
Field 'signature_date' not found. Available fields: customer_name, order_total, signature_date_signed
```

The message names the field that could not be found and lists the fields that do exist, one of which, `signature_date_signed`, closely resembles the missing name.